**Building a Go struct that had nothing but `Type`**

*`BetaManagedAgentsAlwaysAllowPolicyParam` only ever had a `Type` field. In v2 I'm told not to set that, so how do I create one?*

You have two options in Go SDK v2 (Claude API version `2026-10-21`). Structs whose sole field was a required one-value `Type` now come with a constructor, which for this beta struct is `NewBetaManagedAgentsAlwaysAllowPolicyParam()`. When the struct is a member of a union, you can instead set the union's field to a pointer to the empty struct:

```go
OfAlwaysAllow: &anthropic.BetaManagedAgentsAlwaysAllowPolicyParam{}
```

You don't name a type value in either form, and the JSON that the SDK sends matches what v1 sent.